Claude Opus 5.5 keep-alive savings were measured at two effort levels on September 19 and 20, 2026. A keep-alive is a `max_tokens: 1` request that refreshes the 5-minute prompt cache during a pause. With 5% and 10% of turns paused, keep-alives beat the 1-hour cache by 8% to 13% at the default `medium` effort and by 10% to 18% at `high`; removing between-session noise gives about 10% to 15%. A long pause before every turn reversed the outcome: keep-alives cost 9% to 10% more at 20 minutes and 56% to 58% more at 45 minutes.